**Cowork in Claude Desktop (Claude for Government setting)**

**Cowork in Claude Desktop** is an on-by-default setting on the Claude for Government **Config** page. It lets members give Claude longer tasks, such as research, analysis, and drafting documents, which Claude works through on its own in Claude Desktop. Without Cowork, members cannot continue their Cowork tasks. Claude Desktop versions earlier than 1.30096.1 can still show Cowork while the setting is off, but they do not run its tasks.